A team lead named Olu commits a line to his repository's `.claude/settings.json`, hoping that everyone who clones the project will see typos underlined in their Claude Code prompts. Nobody does. Moving the line to `.claude/settings.local.json` changes nothing either.

The location is the cause. Claude Code ignores the `spellcheck` setting in both of those project files. It reads the setting from three places only:

* User settings in `~/.claude/settings.json`, which apply in every project that person opens
* A JSON file passed to `--settings`, which applies to that session only
* The organization's managed settings, which apply to every user who receives them

Olu can ask teammates to put this in their user settings:

```json
{
  "spellcheck": { "enabled": true }
}
```

Each of them also needs aspell, hunspell, or ispell on their `PATH`.